The `.vcxproj.filters` file is where the `zoom-meeting-sdk-windows` skill, of the partner-built Zoom plugin for Claude, places `config.json` under a "Config" folder in Visual Studio's Solution Explorer. One item group declares the `Config` filter with a unique identifier, where `{GUID-HERE}` is a placeholder for a GUID. A second item group assigns the file to that filter.

```xml
<ItemGroup>
  <Filter Include="Config">
    <UniqueIdentifier>{GUID-HERE}</UniqueIdentifier>
  </Filter>
</ItemGroup>
<ItemGroup>
  <None Include="config.json">
    <Filter>Config</Filter>
  </None>
</ItemGroup>
```